**Worked example: updating a launch task with the Astravue App for Claude**

Suppose a project lead has added the Astravue App to Claude and wants to tidy up one task in a product launch project. The app gives access to an Astravue workspace directly from Claude, where tasks, projects and spaces can be searched, created and updated.

**Step 1: find the task.** The lead searches for the launch task from the conversation. The app's marketplace listing says that every request runs with the user's own Astravue permissions, so Claude sees exactly what the lead sees in Astravue and nothing more.

**Step 2: review it.** Interactive task and project views open inline, within the conversation, which gives the lead a chance to review the task before acting.

**Step 3: name the items to change.** The listing describes write actions as explicit and scoped to the work items that the user names. The lead therefore states which task and which project each change concerns.

**Step 4: make the additions.** Each intended change has a listed tool whose name matches it:

| Intended change | Matching tool |
|---|---|
| Record a dependency | `astravue_add_dependency` |
| Bring a colleague into the project | `astravue_add_project_member` |
| Put a tag on the task | `astravue_add_tag_to_task` |
| Leave a comment on the task | `astravue_add_task_comment` |

All four names share the `astravue_add_` opening.